**`user_profile_id` in Java, PHP, C# and Go**

`user_profile_id` ties an Enterprise Frontier Safeguards (EFS) bucket to one customer in `POST /v1/organizations/external_storage`, part of the Claude Platform Admin API. Python keeps that spelling, and four SDKs use their own:

- Java: `userProfileId`
- PHP: `userProfileID`
- C#: `UserProfileID`
- Go: `UserProfileID`

Set it to the customer's user profile ID during registration, as the profile can't be added to the bucket later.